**Q: To save money while hill-climbing my Claude app, could each round score a random half of the eval set? It should average out, right?**

Score the whole set every round. Hill-climbing means repeatedly changing a Claude-powered app and re-scoring it on a fixed eval, and a round in `/claude-api hillclimb` has two parts. First, one change is applied to the actual files in your codebase. Second, the full eval runs, covering every case at the rep count (repetitions per case) you chose.

The reason is comparability. When no round skips cases, any score in the history can be set directly beside any other, including the baseline. With a random half, two rounds would be graded on different cases, and their numbers would no longer line up.